EFS (Enterprise Frontier Safeguards), the beta Zero Data Retention offering for eligible organizations using Claude's most capable models, has a definite starting point: the time at which its configuration takes effect. It does not reach back to traffic from before the setup. Anything written earlier remains in the place where it was written, and it stays there until it expires.